The container element in Zoom Meeting SDK Web Component View, the element passed as `zoomAppRoot`, determines how large the embedded meeting UI is, according to the Zoom plugin's Component View skill. Dynamic resizing therefore comes down to changing that element's `style.width` and `style.height`. In the skill's example the container has the ID `meetingSDKElement` and grows to 1200 by 800 pixels.

```javascript
// Just resize the container
document.getElementById('meetingSDKElement').style.width = '1200px';
document.getElementById('meetingSDKElement').style.height = '800px';
```